**Token accounting from the Claude API**

Token accounting in an eval means storing, for every result row, the token counts that the Claude API itself reported. Four kinds belong in the record: input, output, cache-read and cache-write tokens. All four are taken from the `usage` block of the response. Estimating them is not an acceptable substitute, because an estimate based on string length can be wrong by a margin large enough to reverse which of two variants looks cheaper.